Every test that Hana, a freelance developer, wrote for a client's support prompt reuses one FAQ, so she cannot tell how the prompt behaves with other policy text. The Claude Cookbook recipe "Generate synthetic test data for your prompt template" (August 2024) fits, because Claude invents values for all of a template's variables, the double-braced placeholders that change between uses. The recipe is a Python notebook on the Claude API with the model set to `claude-sonnet-5-5`. In its example, generating another test case for the same customer support template produced one that was still about Acme Corporation, but the question was different and so was the knowledge base. Both the QUESTION and DOCUMENTS values changed. Hana can rerun the generation code on her client's template and inspect the new documents and question that it prints.